**After payroll is staged: vendors, cash and month-end**

With payroll covered and the run waiting for the owner to submit, the vendor side usually comes next, and `/pay-the-bills` handles it against the cash picture already displayed. An owner tracking whether invoice reminders turn into payments can use `cash-flow-snapshot`, while `/close-month` fits the end of the period. Suggestions are capped at three, and anything turned down earlier in the same session is not repeated. These closing rules are set by plan-payroll, a skill in Anthropic's Small Business plugin.